`claude-sonnet-5-6` and `claude-haiku-4-5` are examples of valid model IDs on Claude Platform on AWS, naming Claude Sonnet 5.6 and Claude Haiku 4.5. Each is the plain ID that the first-party Claude API uses for the same model. The platform has no Bedrock-style ARNs for models and no `anthropic.` prefix, so the `model` value in a request is written without either one.